A shared lock is how replicas of a token-refreshing service coordinate in Claude Platform Linked billing (beta). Hold it from the moment you read a customer's stored OAuth tokens until the new ones are stored, so that one service performs one refresh at a time per customer. Two more safeguards go with it. Disable automatic retries for the refresh request in the HTTP client and in any proxy, and save the new refresh token before using the new access token. All three prevent a used refresh token from being sent late, which ends the customer's connection.